**I've built a few video apps, and my guess is that the Zoom plugin's education scenario for Android covers only screen layout. True?**

Layout is only half of it. The "Education small-group Android client" scenario does call for dynamic layouts, both for the active speaker and for breakout-like flows. Its second point concerns recording: the app surfaces the local recording policy and the consent state in the UI, where users can see them. This is the fifth and last of the high-level Android scenarios for the Zoom Video SDK in the `video-sdk` skill of the Zoom plugin, a partner-built Claude plugin in Anthropic's knowledge-work-plugins GitHub repository.